**Q: What's in `scripts/` in claude-for-legal?**

The `scripts/` directory of Anthropic's Claude for Legal repository (anthropics/claude-for-legal) contains five files:

```
deploy-managed-agent.sh
validate.py
orchestrate.py
lint-tool-scope.py
test-cookbooks.sh
```

Two are shell scripts, `deploy-managed-agent.sh` and `test-cookbooks.sh`. The other three are Python files: `validate.py`, `orchestrate.py` and `lint-tool-scope.py`. The directory is at the top level of the repository, next to the plugin directories such as `litigation-legal` and `law-student`, the `external_plugins/` folder of partner-built plugins, and `managed-agent-cookbooks/`, which holds the Claude Managed Agent cookbooks.